`pause_after_compaction`, an option of beta threshold compaction (`compact_20260112`) in the Claude Messages API, pauses the API even when no summary gets written. The `compaction` block, which normally holds the summary, then has `content` (`Content` in C# and Go) equal to `null`. The SDKs express this as `None` in Python, `nil` in Ruby, `Optional.empty()` in Java and `""` in Go. Keep the original messages when continuing from such a pause.